Priority Tier commitments on the Claude API, which are no longer sold but stay usable through their contract end date, each spell out four terms. The first is a number of input tokens per minute, and the second is a number of output tokens per minute. The third is the commitment duration, which is 1, 3, 6, or 12 months. The fourth is the specific model version that the prioritized capacity is for. Service tiers, including this one, are legacy.